A portfolio manager reads a draft profile of a networking vendor and notices that every claim in it comes from the vendor itself. She asks her analyst where information about the industry and the rivals should come from.

Task 1 (Company Research) of the initiating-coverage skill separates primary sources, which concern the company, from secondary sources, which concern the industry and competition. The skill is published by Anthropic in the equity-research plugin of the GitHub repository anthropics/financial-services.

Five kinds of secondary source are named: competitor websites and SEC filings; industry research reports (Gartner, Forrester, IDC, etc.); news articles and trade publications; market research reports; and LinkedIn profiles for key executives. The analyst can go down that list and add what the draft lacks, beginning with the rivals' own sites and filings.